Ingrid, an architect at a developer tools startup, has two requests for the Model Context Protocol (MCP). One is to clarify a vague sentence in the specification. The other is a new kind of behavior between clients and servers, which her team currently imitates with a private convention. She assumed both could be filed as ordinary tickets. Only the first is that simple, because bug fixes and clarifications do not need a formal proposal. The second changes the protocol itself, so it must go through a Specification Enhancement Proposal (SEP). A SEP needs a sponsor, which is either a working group or the Core Maintainers. Ingrid opens an issue in the specification repository for the unclear sentence, and for the new behavior she brings the idea to the working group that covers the area.